# Decision guide: retry, wait, update or reconfigure?

Claude Desktop shows "Claude's SSH sign-in helper isn't working on this computer" when the program that presents OpenSSH prompts in an SSH remote session is missing or faulty. The `What failed:` line under **View details** decides the response.

| `What failed:` says | Response |
| - | - |
| `it is missing` | Reinstall Claude Desktop on macOS or Linux. Update it on Windows. |
| `its test run failed`, `its test run timed out`, `its test run sent no answer`, `its test run could not be started`, or on Windows `it failed while starting up` | Try again. If the card returns, quit and reopen the app. If both fail, reinstall on macOS or Linux, or update on Windows. |
| `its token file could not be written` (Windows) | A file under the user's `%TEMP%` folder couldn't be written. Try again. |
| `ssh seems unable to start it, though Claude can` | Don't retry yet. Change the application control policy. |
| `it cannot reach Claude because ssh's stderr is redirected, for example by a wrapper script` | Change the program that `sshClientPath` names, or the first `ssh` on the user's `PATH`, so that standard error is left untouched. |

**When waiting is required.** For `ssh seems unable to start it, though Claude can`, each attempt can send empty passwords to the host, and those can count toward an account lockout. The user should hold off until the policy lets `ssh` start the helper: `claude-ssh-askpass` on macOS and Linux, or the program on the `Not working:` line on Windows.

**Why Windows gets an update.** Uninstalling or resetting the MSIX package can delete data kept in it, so neither admins nor users should do that, even if the card suggests reinstalling. Update or deploy a newer version, and contact your Anthropic representative if none is available.